**I inherited an MCP tunnel with a custom install name, deployed through Kustomize. An upgrade step links to another page that says `mcp-tunnel` again. Do I switch back to that name there?**

Keep your own name. For a Claude Enterprise MCP tunnel installed under something other than `mcp-tunnel`, substitute its install name in each upgrade step and command, including those on linked pages, unless a step says otherwise.

For Kustomize, follow the Helm instructions wherever your tool has none of its own. The same fallback covers `kubectl apply` in general and Argo CD. Helm commands assume `values.yaml`. If you also have a Docker Compose install, run its commands in that install's deployment directory. All of these defaults yield to a step that states something different.